Anti-money laundering analysis is the example of a sensitive use case for which Anthropic's financial services guide to building autonomous AI agents considers complete isolation critical. A financial institution can keep that isolation and still link Claude to internal systems, the guide says. The means that it identifies are private endpoints in the institution's virtual private cloud (VPC), a capability that it describes for Amazon Bedrock.